A dim line such as `1 mod active · first-mod` tells you how many mods (plugins made of event handlers) a Claude Code terminal session loaded and what they're called. In that example, one mod named `first-mod` is active. The line is the place to confirm that a mod you installed loaded. It appears under the tabs when you enter `/plugin` at the prompt.